**Q: What's the actual difference between turning down `effort` and switching to a smaller Claude model? Both seem like "pay less, get less."**

They change different things. The Claude API's `effort` parameter scales how many thinking and tool-use tokens the model spends, while the same model keeps running. Lowering it cuts output tokens and turns and keeps capability intact. Swapping the model string changes the per-token price and also the intelligence ceiling.

That is why `effort` on your baseline model is the lever to try first. In the Claude Cookbook's cost optimization guide (August 9, 2026), the first trial of its Opus baseline went from $0.1498 per task at `high` to $0.1206 at `low` and passed 10/10 both times. Check that your model supports the parameter, because Haiku 4.5 doesn't take `effort` at all.